**How to upload a file with the Anthropic Python SDK and report a failed attempt**

Start from where the data is, because `client.files.upload()` accepts three kinds of value for `file`.

1. For a file on disk, give it a `PathLike` object such as `pathlib.Path`.
2. For bytes already in memory, build a tuple of `(filename, content, content_type)`, in that order.
3. For an open binary handle, pass the `BinaryIO` file-like object.

```python
from pathlib import Path
import anthropic

client = anthropic.Anthropic()

try:
    client.files.upload(file=Path("/path/to/file"))
    client.files.upload(file=("file.txt", b"my bytes", "text/plain"))
except anthropic.APIStatusError as err:
    print("API returned", err.status_code)
    print(err.response.headers)
except anthropic.APIConnectionError as err:
    print("Connection failure or timeout:", err.__cause__)
```

With `AsyncAnthropic` the interface is identical. A `PathLike` argument is read asynchronously by the async client itself, so your code has no separate read step to write.

Next, decide how much a failure report should say. When the SDK cannot connect, or when the API replies with a 4xx or 5xx status, the exception is a subclass of `anthropic.APIError`. Catching that base class covers both situations. The example names two subclasses because they hold extra detail:

- `APIStatusError` is raised for an error response from the API. Look at `status_code` for the status and at `response` for the raw `httpx2.Response`, which includes the headers.
- `APIConnectionError` is raised when the API cannot be reached. A timeout raises `APITimeoutError`, which inherits from it, so the second `except` clause handles timeouts too. The exception that caused the failure is stored in `__cause__`.